**`SessionStart` matcher values in Claude Code**

The matcher of a Claude Code `SessionStart` hook, the value that determines when the hook fires, reflects how the session was initiated. Five values exist:

| Matcher | Fires for |
| :- | :- |
| `startup` | A new session |
| `resume` | `--resume`, `--continue`, or `/resume` |
| `clear` | `/clear` |
| `compact` | Auto or manual compaction |
| `fork` | A new session forked from an existing one |